**Q: I thought routing in LlamaIndex only made sense with separate document collections. Why does the Claude example have two indices when there's just one essay?**

Because the two indices serve different kinds of questions about the same text. The Claude Cookbook RouterQueryEngine notebook (March 1, 2024) builds both from one `documents` variable in Python:

```python
from llama_index.core import SimpleDirectoryReader, SummaryIndex, VectorStoreIndex

documents = SimpleDirectoryReader("data/paul_graham").load_data()
summary_index = SummaryIndex.from_documents(documents)
vector_index = VectorStoreIndex.from_documents(documents)
```

`SummaryIndex` is there for summarization questions, and `VectorStoreIndex` is there for questions about specific context. Both classes come from `llama_index.core`. Separate collections are not a requirement: `RouterQueryEngine` can route among indices over the same documents or over different ones.